**Q: How do I check through an API how long our people stay signed in to Claude before they have to log in again?**

Call the Claude Compliance API endpoint `GET /v1/compliance/organizations/{organization_id}/settings`, which returns the settings currently in force for an organization, and look in the `settings` array for `account_session_duration_seconds`. It is an integer setting: the count of seconds after which members must sign in again. Admins know it by the label "Shortened session length". An entry for an eight-hour session would look like this:

```json
{"type": "integer", "name": "account_session_duration_seconds", "value": 28800}
```

Mind the unit, which is seconds. As with any integer setting from this endpoint, a null `value` means that no limit is in force.